**Three unrelated tasks, no time to watch them**

A flaky test needs investigating, a pull request needs review, and a bug needs fixing. None depends on the others, and none needs you to follow Claude step by step. In Claude Code you can send them off as three rows on one screen, keep working in another window, and return only when a row asks for input or shows a result. No transcript scrolling is needed to learn where each stands. That screen is agent view, a research preview feature started with `claude agents`.